"Can't check this email's label" has two causes in Claude for Outlook that relate to the mailbox or the Outlook version, and both apply while the organization blocks at least one Microsoft Purview label through sensitivity label blocking (Enterprise plans). Email in a shared or delegated mailbox shows the message, since Claude for Outlook does not support these mailboxes. In some older versions of Outlook, every draft shows it, and the fix is to update Outlook or use Outlook on the web.